**Capacity planning: how much data does the offline Claude Desktop on 3P push to a Linux SSH host, and is it a one-time thing?**

Expect about 3 MB for the remote server and about 100 MB for the Claude Code engine. With the offline installer, Claude Desktop on third-party (3P) uploads both programs to the Linux host over the SSH connection itself.

It isn't one-time. The upload happens for each user account on a host and for each Claude Desktop version. If three people each use their own account on the same Linux host, that's three uploads of roughly 103 MB each. When you distribute a new Claude Desktop version, plan for the upload again on each of those accounts.